A game studio's tools engineer, Marcus, blocked a build server for Claude months ago and now wants to let requests through, without deleting the rule and making a new one.

The rule is a Bundle Domain, an entry in a Claude Tag Bundle that allows or blocks requests. Update Bundle Domain, in the beta Organization API, changes it in place, and the Bundle Domain keeps its identifier:

```
POST /v1/organizations/claude_tag/bundles/{bundle_id}/domains/{domain_id}
```

The update is partial. Any field that Marcus leaves out stays unchanged, and that holds for fields inside `match` as well. His edit carries one extra requirement, though: a request that changes `action` must also send `ports`, `methods`, and `path_patterns`. Marcus therefore includes all three next to the new `action`. An update that leaves `action` alone can send only the fields being changed.